**Q: What is `inference_data_privacy` on `anthropic_beta_workspace` for, and does it need anything switched on in the config?**

In the Anthropic Terraform provider, `inference_data_privacy` sets where the workspace's retained inference data and transcript copies go, and whether Anthropic's human review applies. To use it, put `efs-2026-10-01` in `betas`, the list of values sent in the `anthropic-beta` header. Without that value, an apply that sets the argument fails, and Terraform reads no value for it.

```terraform
resource "anthropic_beta_workspace" "example_beta_workspace" {
  name  = "Workspace Name"
  betas = ["efs-2026-10-01"]
  inference_data_privacy = {
    safeguards_storage = {
      external = {
        external_storage_id = anthropic_beta_external_storage.example_beta_external_storage.id
      }
    }
  }
}
```

An `external` value like this one also requires that Anthropic has enabled your organization for External Storage.